**I just got pointed at the analytics page for Claude Code's Code Review and haven't opened it yet. What's on it?**

The dashboard at claude.ai/analytics/code-review has five sections covering Code Review, Claude Code's pull request review feature:

- **PRs reviewed by Code Review** gives a daily count of pull requests reviewed in the selected time range.
- **Code Review cost** gives spend so far this month and shows an amount only when the current month is selected.
- **Code Review feedback** counts review comments auto-resolved because a developer addressed the issue.
- **Code Review findings** gives a daily count of findings by severity level from reviews Claude posted.
- **Repository breakdown** gives per-repository counts, estimated cost, and a per-PR view.

The cost figures can differ from your invoice, and your Anthropic bill has the invoice-accurate amount.